Nine file extensions are covered when Claude Code uses clangd, the C/C++ language server, through Anthropic's plugin for it. Files ending in `.c`, `.cc`, `.cpp`, `.cxx` or `.C` are supported, and so are files ending in `.h`, `.hpp`, `.hxx` or `.H`. That set is published under the heading "Supported Extensions" in the README of the plugin, which is called clangd-lsp.